# Reading the `mcp-proxy` log when a renewed certificate doesn't load

**Symptom.** You wrote a new `tls.crt` and `tls.key` to a Claude Enterprise MCP tunnel install that uses your own certificates. Two minutes have passed, and the proxy's log, `mcp-proxy`, has no `TLS certificate reloaded` line.

**Case 1: the log shows `reload cert failed` and no reload follows.** The proxy is still serving the old certificate. Correct the files.

**Case 2: no failure is logged, the install runs on Docker Compose, and you used `mv` or `install`.** The proxy doesn't see a file that either command replaced. Create both containers again, and they start with the new files. For later renewals, copy over the old files with `cp` from the deployment directory, where `/path/to` stands for the directory that holds the new pair:

```bash
sudo cp /path/to/tls.key data/tls.key && sudo cp /path/to/tls.crt data/tls.crt
```

**Case 3: no failure is logged, and case 2 doesn't apply.** The proxy didn't see the files. Check that you wrote them to this install.

**When this entry doesn't apply.** On Helm, pods in `Init` are deleted so that they restart, and the log check is skipped.

**What the log can't tell you.** The proxy has no way to detect a server certificate that the tunnel doesn't trust. If one is deployed, the tunnel stack looks healthy while every request fails. For that reason, each certificate that you issue needs its check before deployment, and a renewal should continue only if that check passes.